**We moved our PHP service from Claude Opus 5 to Claude Opus 5.5. Where do I adjust how deeply it reasons, and is the starting point the same as before?**

The control is effort, a setting in the `outputConfig:` argument of `$client->messages->create(...)` in the Anthropic PHP SDK. On Claude Opus 5.5, Claude Opus 5.6 and Claude Sonnet 5.6, effort is how you set thinking depth; a thinking token budget is rejected with a 400. The starting point differs from what you had: these three models default to `medium`, while Claude Opus 5 defaults to `high`. If your requests never set effort, the migration took you from `high` to `medium`, and you need to set it in `outputConfig:` to keep the earlier level.